**The `attestation` object in Compliance API security posture results**

Each control returned by the Claude Compliance API call `GET /v1/compliance/organizations/{organization_id}/security_posture` has an `attestation` field. When it is not `null`, it is an object with four fields:

- `state` (string or null): whether the attestation is in effect.
- `attested_at` (RFC 3339, UTC): when the attestation was made.
- `comment` (string or null): the saved comment, at most 2,000 characters long.
- `attested_by` (object or null): the person who attested.

The `comment` is `null` when none was saved, and also whenever the top-level `comments_status` field has any value other than `available`.